Release notes for a piano-practice coach built on the Claude API are half written. The team's workspace began recording Anthropic staff views of its content at 10:00 today, and the developer wants to say that every conversation, old or new, is now tracked.

That wording overstates Access Transparency, the feature that writes an `anthropic_access` event to the Compliance API Activity Feed for each human view of covered content. It applies from the time it is enabled for an organization or workspace, and content might take up to 2 hours after enablement to become covered.

Older conversations are a separate case. Content already in the retention window might generate events when accessed, but Anthropic does not guarantee coverage for anything written before enablement. The accurate note gives the enablement date as the start of reliable coverage, mentions the possible 2-hour delay, and promises nothing for earlier content.